**Combining human and AI strengths**

Generative AI, meaning AI that creates new content such as text, images and code, is most effective in applications that combine its strengths with human ones. Claude Academy's AI Fluency for K-12 Educators course spells out the human share: critical thinking, judgment, creativity and ethical oversight. The course describes these as contributions that people provide and AI can't.